**Q: Since Claude for Manufacturing comes from Anthropic, I assume it's actively maintained and I can send a pull request if I fix a bug. Right?**

No. Claude for Manufacturing, Anthropic's plugin of plant skills in the `claude-plugins-official` repository, carries a maintenance status of "Reference implementation." It is not actively maintained or monitored, and it does not accept contributions, so a bug fix has no contribution route. You also shouldn't count on a reply if you report a problem, because issues and pull requests may not receive a response. The project is provided AS IS, without warranty.